**The `*.` prefix in `allowed_hosts`**

`*.` at the start of an `allowed_hosts` entry lifts the exact-match rule of this environment host list in Claude Managed Agents (beta header `managed-agents-2026-04-01`). Without the prefix, an entry matches one exact host. Entries in a web tool's domain list behave differently, since each covers its subdomains. Take the tool entry `docs.example.com`: it is within `["*.example.com"]` and within `["docs.example.com"]`, but it is not within `["example.com"]`.